Jonas is building a replay tool that lines up exported Claude Code log entries with the session transcripts saved in `~/.claude/projects/*/*.jsonl`. Matching on timestamps has been unreliable.

The `claude_code.user_prompt` OpenTelemetry event gives him a proper key. Its `message.uuid` attribute is the UUID of the resulting user message and matches the persisted transcript entry.

His tool must handle two exceptions. Command dispatches have no `message.uuid`, because a command can produce zero or many messages. For a prompt that Claude Code took from the queue during a turn (`delivery.mode` is `mid_turn`), the value is found in `attachment.source_uuid` of the transcript's `queued_command` attachment entries, and not every `mid_turn` event has such an entry.

The transcript format is internal to Claude Code and changes between versions, so this join can break on any release.